**How agents in one session keep separate contexts and configs**

When a coordinator agent delegates to other agents in Claude Managed Agents (beta), their conversations do not merge into one history. Every agent gets an event stream isolated from the others' context, and it brings along the settings in its own config: model, system prompt, tools, MCP servers and skills. A worker defined with a narrow system prompt and few tools runs with those settings. The unit that provides this per-agent isolation inside a multiagent session is called a thread.